A reviewer at a Claude Enterprise organization may spot one run of a Claude Code cloud scheduled task among listed cloud sessions while most other runs of such tasks are nowhere to be seen. This is expected behavior. Runs of that kind are mostly omitted, but one tied to a project in the new projects experience can show up. Both the omission and the project exception are properties of the remote session list, the Compliance API's read-only listing of cloud sessions.